Who authorizes it when Anthropic preserves a record under its own encryption instead of the customer's key? For customers using customer-managed encryption keys (CMEK), the answer is a human reviewer, whose decision must be explicit. Anthropic's retention policy for commercial data then applies to that preservation. These two conditions hold in all cases but one, and the carve-out is CSAM screening.